Filmmakers use a festival-deadline researcher that sometimes needs three or four requests to finish one long web search job. The Python code assumes each reply is cumulative, so it builds every follow-up from the question plus the newest reply. Early deadlines disappear, and occasionally a 400 comes back.

On the Claude API, those interrupted replies have `stop_reason: "pause_turn"`, and the response to a continuation holds only new content. It does not repeat what earlier paused responses contained. A request that omits an earlier paused response loses that work and can return a 400 error.

The history has to grow by appending:

```python
messages.append({"role": "assistant", "content": response.content})
```

Doing this after every pause keeps each paused response in `messages` in its original order. Each continuation also includes the same tools, and the number of continuations should be capped.